`report.html` and `narrative.md` are the files that hold the detail produced by the `/claude-api hillclimb` workflow, which improves a Claude-powered app in rounds against a fixed eval. Chat messages stay short, with one concise update per round covering what was run, the score, what will be tried next and a path or link to open. Fuller findings go into these two files.